Mapping product names to prices looks like a job for a dictionary, but with Claude API structured outputs (schema-held responses) that design silently loses the data. When the names are known in advance, declare each one as its own key. When they aren't, model the data as an array whose items are `{key, value}` pairs. The reason lies in how the Claude Python and TypeScript SDKs treat `dict[str, float]` and `z.record()`: they send an object with no keys, so the result is `{}` with no error.